An HTTP 200 response whose JSON body has `"type": "skill_deleted"` indicates that the Claude API deleted a Skill. The body also gives the removed Skill's ID, under `skill_id` and again under the deprecated `id`:

```json
{"id": "skill_01JAbcdefghijklmnopqrstuvw", "skill_id": "skill_01JAbcdefghijklmnopqrstuvw", "type": "skill_deleted"}
```

This is the success response of the Delete Skill endpoint, which is called with `DELETE /v1/skills/{skill_id}`.